**Everyone got locked out right after our Claude Enterprise seats flipped from Standard/Premium. What do I check first?**

Start with the org-level spend limit in Organization settings → Usage. If an admin at some point set the organization's limit on usage credits to $0, that $0 persists through the migration to Claude Enterprise seats. Because the org-level limit now covers all consumption and no longer just usage credits, a $0 value blocks all access, and users may be shut out immediately after the switch. Admins whose migration is still ahead can open the same page now and raise a $0 limit before it has that effect.